**Reviewing a teammate's pull request: it prepends `anthropic.` to the Claude Mythos 5.1 model ID for every cloud platform. Correct?**

No, that change would produce the wrong ID almost everywhere. Only the two Amazon Bedrock platforms add a prefix, and their prefixes differ from each other:

```
Amazon Bedrock                     anthropic.claude-mythos-5-1
Amazon Bedrock (bedrock-runtime)   global.anthropic.claude-mythos-5-1
```

The remaining four platforms take the plain ID `claude-mythos-5-1`. They are the Claude API, Microsoft Foundry, Claude Models on Google Cloud (Google managed) and Claude Models on Google Cloud (Anthropic managed). Ask your teammate to pick the ID per platform. Keep in mind that Claude Mythos 5.1 is available only to organizations verified through Anthropic's verification programs.